Marco is automating a warehouse's old stock-count application in Python. He has started writing by hand the tool definition that tells Claude it may take screenshots, click and type, and he would rather spend that time on the code that performs the actions.

The Anthropic Python and TypeScript SDKs have a class for this, called the computer toolset, which is in beta. It supports computer use, where Claude operates a desktop app by requesting actions that the developer's program carries out. Marco subclasses the toolset and writes one method for each action his task needs. The class then builds the toolset's `tools` entry for him. In Python it needs version 1.12.0 or later of the SDK, so he checks his installed version first. As of October 2026, the toolset is available on the Claude API and on Claude Models on Google Cloud (Google managed).